**Q: I'm new to Claude plugins. My guess is that Swift LSP bundles a pile of separate skills, one for errors, one for navigation, and so on. Is that how it's put together?**

No, the Swift LSP plugin in the Claude marketplace includes a single skill, named `swift-lsp`. That one skill covers everything: using SourceKit-LSP, it gives Claude instant error detection, go-to-definition, find-references and type info for `.swift` files. Error checking and code navigation are therefore not split across different skills. The skill's description also lists trigger phrases, the wording it is set to trigger on, and one of them is "swift lsp". Under "What's included" on the plugin's page, `swift-lsp` is the only entry.